**How to give every self-hosted Claude Code session the same MCP servers**

In a self-hosted environment (public beta on Team and Enterprise plans), a runner process on your infrastructure starts each Claude Code cloud session. These steps make MCP servers available to all of the sessions it starts.

1. **Add the servers at image build time.** Use the same `claude mcp add` command as on a desktop install:

```dockerfile
RUN claude mcp add --scope user sidecar -- /usr/local/bin/mcp-sidecar
RUN claude mcp add --scope user --transport http internal http://mcp-gateway.svc.cluster.local:8080
```

   Don't omit `--scope user`. The default local scope stores the server under a per-directory key, and the runner doesn't seed that key into sessions.

2. **Without a container, run the command on the host.** For a runner that is a bare process, run the same command as the runner's user and then restart the runner. Host config is read once, at startup.

3. **Know what gets copied.** The startup snapshot captures the `mcpServers` key from the host's `.claude.json`, a file that sits next to `~/.claude/` and not inside it. From that file, only this key goes into each session's isolated config, while account state and project history are dropped. If `SELF_HOSTED_RUNNER_HOST_CONFIG_DIR` is set, the runner reads `.claude.json` from that directory instead, so an empty directory there turns MCP seeding off.

4. **Verify.** Start a session on the environment and ask Claude to list its MCP tools. When a server is absent, check the runner's startup log. An entry whose `type` the runner doesn't recognize is dropped with a warning, which tells you why the server is missing.